A dietitian has just added a research paper plugin to Claude and is facing an empty message box, unsure how to phrase a first request.

The SciSpace listing in the Claude marketplace offers three example prompts under "Try":

- "Find recent studies on intermittent fasting and cardiovascular health."
- "Add columns for methods, population sample and findings."
- "Search papers on retrieval-augmented generation and summarize the top 5."

The first is a search by topic and happens to suit her field. The second asks for AI-generated columns on the results, which produces what SciSpace calls an evidence table, where studies are compared side by side. The third combines a search with a request for a summary of five papers. She can send the first prompt as written, follow it with the second, and later swap in her own topics.